`end=""` is an argument to Python's `print` function that removes the newline `print` otherwise adds after its output. It matters when printing text chunks that Claude streams through Amazon Bedrock's `converse_stream`, because each chunk is only a small part of the reply. With the argument in place, the chunks join up and the streamed text reads naturally. In this loop, `response` is the result of `converse_stream`:

```python
for event in response["stream"]:
    if "contentBlockDelta" in event:
        chunk = event["contentBlockDelta"]["delta"]["text"]
        print(chunk, end="")
```